Some Workload Identity Federation rules, used to authenticate non-interactive workloads to the Claude API, need a workspace ID. With the Anthropic CLI (`ant`), exporting `ANTHROPIC_WORKSPACE_ID` alone doesn't deliver it, because without a profile the CLI leaves that variable out of the exchange. The working setup has two parts: a federation profile that carries the `workspace_id` config key, and the `ANTHROPIC_PROFILE` environment variable holding the name of that profile.